**When reading the code finds nothing**

A team rereads its prompt assembly several times and sees no reason for the Claude API prompt cache to miss. The fault may exist only in the bytes on the wire: a serializer whose output varies, a dependency that shuffles keys or fields, or a value fixed for the duration of one request and regenerated for the following one. Reviewers looking at code tend to overlook these. Placing two successive real request bodies side by side reveals them, which is the purpose of payload diffing.